**What AsyncLocalStorageContextManager does in an Anthropic SDK tracing setup**

*A teammate's OpenTelemetry setup for our TypeScript Claude service includes a line with `AsyncLocalStorageContextManager`. It looks like boilerplate to me. We already register a tracer provider, so can I delete it?*

Keep it if you want the spans from the Anthropic TypeScript SDK (`@anthropic-ai/sdk`) to appear as children of your own spans. That line registers the context manager, which is the piece that lets SDK spans nest under yours, and it is a separate registration from the tracer provider. The class is in `@opentelemetry/context-async-hooks`, while `context` is in `@opentelemetry/api`:

```typescript
import { context } from "@opentelemetry/api";
import { AsyncLocalStorageContextManager } from "@opentelemetry/context-async-hooks";

context.setGlobalContextManager(new AsyncLocalStorageContextManager());
```